Running the Claude Cookbook content moderation notebook a second time does not compile the `product_listings` or `ugc` policies again. After the first compilation, the notebook writes the resulting ruleset to disk and reads it back whenever the file exists. The `ad_creatives` domain skips this path because it runs on the hand-written golden ruleset. Cached rulesets are saved as `evaluation/compiled/<name>.json`, where `<name>` is the domain, for example `evaluation/compiled/ugc.json`.